Noor's consultancy has clients on different clouds, and she has copied four near-identical scripts that each fetch a skill revision. One function can replace them.

The Get Skill Version endpoint is callable through the Claude API, Claude Platform on AWS, Google Cloud (Anthropic managed) and Microsoft Foundry. All four end in `/v1/skills/{skill_id}/versions/{version}`, while the base URL and authentication differ:

- The Claude API uses `https://api.anthropic.com` with an API key as a bearer token.
- Claude Platform on AWS uses `https://aws-external-anthropic.$AWS_REGION.api.aws` with SigV4 signing.
- Google Cloud (Anthropic managed) uses `https://claude.googleapis.com/v1/projects/$ANTHROPIC_GOOGLE_CLOUD_PROJECT/locations/global/workspaces/$ANTHROPIC_GOOGLE_CLOUD_WORKSPACE_ID/invoke` with a gcloud access token as the bearer token.
- Microsoft Foundry uses `https://$ANTHROPIC_FOUNDRY_RESOURCE.services.ai.azure.com/anthropic` with an `api-key` header.

Noor can build the shared path suffix once and keep the base URL and credentials as per-client settings.